**Q: Nobody can click an approval prompt in `claude -p`, so I figured hooks from our server-managed settings just get ignored there. Right?**

Often they apply. Claude Code can't show the approval dialog in a non-interactive run, such as `claude -p`, an Agent SDK session, the VS Code extension's chat panel, or the desktop app's Code tab. Settings that would need approval usually take effect for that run if a gateway sent them, or if the sending organization meets two conditions: the machine's `forceLoginOrgUUID` is unset or includes it, and, on v2.1.337 or later without `forceLoginOrgUUID`, `allowedAdminConsoleOrgUUIDs` is unset or includes it. Claude Code doesn't record these settings as approved and usually doesn't cache them, so the next run must fetch them again.